**Q: How do I put a cap on spending through the API, and how do I remove it later?**

A: The Claude API's beta Organization endpoints call these caps spend limits and provide four basic operations for them:

```
POST   /v1/organizations/spend_limits
GET    /v1/organizations/spend_limits
GET    /v1/organizations/spend_limits/{spend_limit_id}
DELETE /v1/organizations/spend_limits/{spend_limit_id}
```

A `POST` to the collection path sets a spend limit, and a `GET` to that same path lists the organization's spend limits. The other two calls work on one limit identified by its `spend_limit_id`: `GET` retrieves it and `DELETE` deletes it. To remove a cap, send the `DELETE` request with that limit's ID in the path.